A property-listing site asks Claude to "write a description" for each home. The results vary in length and layout and miss the house style, so the developer has written cleanup code to trim them.

The prompt is the thing to fix. Current Claude models, including Claude 4.6 and later models and Claude Haiku 4.5, respond well to clear, explicit instructions, and stating the output format and constraints can improve results. A helpful picture is Claude as a brilliant but new employee who lacks context on the company's norms and workflows. Such an employee would need the house style spelled out:

```text
Write a listing description for this home. Use two paragraphs of plain text, 80 words in total at most. Describe the interior first and the neighborhood second. Leave out the price.
```

The more precisely the developer explains what he wants, the better the result.